**Refreshing a sign-in under Trusted Devices**

Trusted Devices requires a recent sign-in for Claude Code Remote Control. To refresh it, a member signs in again or confirms presence with Face ID, Touch ID, Windows Hello, or a passkey. After the sign-in ages past 18 hours, the next Remote Control interaction shows a single such prompt, though a browser with an accepted device-bound sign-in might not prompt. Confirming in a browser or the desktop app needs a passkey on the account that works on that device. Members without one there sign in again, as do members on a phone without biometrics.